**Q: I just noticed that Get Tunnel in the Admin API is marked deprecated, and we call it in production. Is it already broken? Do I have to drop everything today?**

It isn't broken. Existing integrations that call `GET /v1/organizations/tunnels/{tunnel_id}` in Anthropic's Admin API to read an MCP tunnel continue to work, provided they send the `anthropic-beta: mcp-tunnels-2026-05-19` header and have the `org:manage_tunnels` scope.

That holds only during the migration window. Once the window is over, the endpoint will be removed, so your production calls need to move before then. The destination is `/v1/tunnels` on the Claude API, which takes the `anthropic-beta: mcp-tunnels-2026-06-22` header and a WIF token with the `workspace:manage_tunnels` scope.